**Q: In Anthropic's claude-for-manufacturing plugin, what is the "quality register record", and which skills touch it?**

It is one of the plugin's handoff contracts, kept in the claude-plugins-official GitHub repository and at contract version 1. The contract defines the row that represents one nonconformance report (NCR) in the plugin's quality register. Two skills write to that row. `ncr-writeup` creates it, updates it, and closes it, and the close happens on the user's word. `root-cause-capa` adds the investigation fields, such as the leading cause candidate and the last step drafted in the 8D, the eight-discipline problem-solving report. Both skills write the required `contract_version` field, which is an integer.